**Q: How do I install the direct cloud setup plugin for Claude in Office?**

Run two shell commands, then one slash command. The first shell command adds the anthropics/financial-services marketplace, and the second installs the claude-for-msft-365-install plugin from it:

```bash
claude plugin marketplace add anthropics/financial-services
claude plugin install claude-for-msft-365-install@claude-for-financial-services
```

After that, inside the session, run `/claude-for-msft-365-install:setup`. The two names differ: the marketplace is added as `anthropics/financial-services`, while the install command uses the suffix `@claude-for-financial-services`. This plugin is the admin tooling that configures the Claude Office add-in to call your own cloud (Vertex AI, Bedrock, or an LLM gateway) instead of Anthropic's API.